Every model on the Claude API's keep-tail compaction list except Claude Mythos Preview is also supported on two other platforms. That leaves Claude Mythos 5, 5.1 and 5.2, Claude Fable 5, 5.1 and 5.2, Claude Sonnet 4.6, 5, 5.5 and 5.6, Claude Opus 4.6, 4.7, 4.8, 5, 5.5 and 5.6, and Claude Haiku 5.5. The two platforms are Claude Models on Google Cloud (Google managed) and Microsoft Foundry (hosted on Anthropic), where this way of summarizing old turns and keeping recent ones verbatim is in beta on the Messages API.